A long-term substitute covering eighth-grade English needs printable materials by morning. He asks at what point the actual documents show up, and whether they trickle out over several messages.

In Anthropic's `k12-lesson-plan-creation` skill, the documents come from Step 5, named Output, and that step happens in one turn. It produces the lesson plan, student materials and observation template. Its timing depends on how the teacher answered the draft offer, the choice between a full classroom-ready packet and a quick draft in chat.

If the substitute chose the full packet, Step 5 runs immediately. If he asked for the quick draft, Step 5 waits while he reviews it and requests changes, and then it runs in the same turn in which he approves the draft and gives the go-ahead.